Short sessions are the norm for a school's IT helpdesk agent, which works through a small batch of tickets and stops. Its developer has heard that throwing out old history saves money and plans to add that everywhere.

The Claude Platform options for this are context lifecycle levers, and on a short job they did not pay in Anthropic's test. The 20-issue triage run on Claude Sonnet 5 cost $0.42 USD with prompt caching and input trimming (image resizing and tool search). Adding context editing, which cleared older tool uses, cost 73% more. Compaction ran once near the end of each run and cost 7% less, below the 10% that Anthropic's chart counts as a change. A prune of large search results rewrote nothing, since no result exceeded its 2,000-character threshold. For similarly short runs, these results favor stopping at caching and trimming.